How can Ngozi prove to her team lead that the follow-up question in her screenplay feedback tool did not make Claude process the whole script from scratch? Stopwatch timings have not convinced him.

Prompt caching in the Claude API reports its work in each response's `usage` object. `cache_creation_input_tokens` counts tokens written to the cache, and `cache_read_input_tokens` counts tokens read from it. Comparing the first turn's write with the second turn's read gives her the evidence.

The Claude Cookbook's multi-turn example (August 14, 2024, `claude-sonnet-4-5`) showed this with a novel in the system prompt. Turn 1 wrote 187,360 tokens. Turn 2 read all 187,360 of them back and wrote only 36 new tokens.

To follow that pattern, Ngozi puts `"cache_control": {"type": "ephemeral"}` on the system text block holding the script and on the newest user message, then logs both fields for two consecutive turns.